The `workspace_` prefix marks a workspace role on Claude Platform. Four exist: `workspace_user`, `workspace_developer`, `workspace_admin` and `workspace_billing`. They form their own list, apart from the Claude Console organization roles `user`, `claude_code_user`, `developer`, `billing` and `admin`. Note that `claude_code_user` has no prefixed counterpart among the four workspace roles.